**I want the fallback model to become the thread's main model. Which fields change in the create request?**

Three things change for a Claude API message thread (beta). Read the `model` value from the `fallback_message` entry in `usage.iterations` and use it as the request's `model`. Remove `fallbacks`. Then review your other parameters so that each is one this model accepts. Don't assume your original values are safe because the fallback attempt succeeded: that attempt might have run with settings different from the ones you sent, so the API might reject values copied from your first request. Send the full conversation with `"thread": {"type": "create"}` and keep the `server-side-fallback-2026-07-01` beta header. The API stores this thread immediately.